**RTMS for Zoom Contact Center and Zoom Phone**

Zoom Contact Center and Zoom Phone both support RTMS streams. Contact Center's start and stop events follow the pattern `contactcenter.rtms_*` and go with a Contact Center App, while Phone's follow `phone.rtms_*` and go with a General App. The RTMS webhooks reference in the partner-built Zoom plugin (anthropics/knowledge-work-plugins) does not name a payload ID for either product and says "See Zoom docs" instead.